**Catching broken search patterns before the log pipeline does**

Aisha is a systems administrator who has Claude, through the Claude API, write regular expressions for filtering server logs. A pattern with an unclosed parenthesis once crashed her filter job, and she wants her prompt evaluation to flag that kind of output.

The regex validator from code-based grading fits here. Code-based grading scores generated code by testing whether it parses as the intended language. For regular expressions, the Python function `validate_regex` compiles the stripped output with `re.compile`, returning 10 on success and 0 when `re.error` is raised:

```python
import re

def validate_regex(text):
    try:
        re.compile(text.strip())
        return 10
    except re.error:
        return 0
```

Aisha runs this on every test case that expects a regex. It confirms that the pattern compiles. A model grader separately evaluates whether the pattern does what the task asked.